**A malformed or foreign resumption token**

The value in `resumption.token` on a request to the beta Claude Messages API has to be the token that the paused response supplied, with no edits. If the value is malformed, or if Anthropic did not issue it, the API answers with HTTP status 400. The response body then shows `resumption_token_invalid` as its `error.details.error_code`.